# The OIDC subject in the Claude Security GitHub Action

When the Claude Security Plugin's GitHub Action signs in through workload identity federation or a cloud provider, the setup needs values that identify the repository: its OIDC subject and two numeric IDs. The first command below prints the subject. The second prints the owner ID, then the repository ID.

```bash
gh api repos/OWNER/REPO/actions/oidc/customization/sub --jq .sub_claim_prefix
gh api repos/OWNER/REPO --jq '.owner.id, .id'
```

The plugin's CI guide assumes GitHub's default subject template, under which the subject takes one of two forms. It is `repo:<owner>@<owner-id>/<repo>@<repo-id>`, or `repo:<owner>/<repo>` for an older repository that lacks immutable subject claims. Renaming or transferring a repository can change the form, and sign-in fails when the wrong form is configured.

Each method matches these values in its own way.

**Federation in the Claude Console** uses a pattern. The rule's **Subject pattern**, found under **Advanced match options**, is `<subject>:*`. The Console pre-fills the form that has no IDs, so a repository with the other form needs it replaced. That rule is enabled only in the chosen workspace, keeps its 10-minute token lifetime and keeps its scope.

**Amazon Bedrock and Foundry** match full subjects. One is `<subject>:pull_request`, and another is `<subject>:ref:refs/heads/<branch>` for every branch on which a scheduled or manual scan runs.

**Google Cloud** tests the repository ID. A Workload Identity Pool has a GitHub provider with issuer `https://token.actions.githubusercontent.com` and the mapping `google.subject=assertion.sub,attribute.repository_id=assertion.repository_id`. The provider's attribute condition compares `assertion.repository_id` with `<repo-id>`, and a service account grants `roles/iam.workloadIdentityUser` to the pool's principalSet for that same ID.